Pointing requests at a regional endpoint stops being an option when a Google managed workload on Google Cloud goes from Claude Opus 4.1, 4.5 or 4.6 to Claude Opus 5.6, since those endpoints don't serve the new model. A multi-region or global endpoint is the replacement. The model ID does not depend on who manages the service: Claude Models on Google Cloud takes `claude-opus-5-6` whether it is Google managed or Anthropic managed.